**Re-fire after ack (On-Call Kit)**

"Re-fire after ack" is a paging-ladder state defined in ONCALL.md, the standing policy of Anthropic's On-Call Kit. It describes a signal that cleared and then tripped again after a person had acknowledged the earlier page. The policy treats this as a new paging decision, which receives its own new entry in `paging-log.md`. The stated reason is that "the old ack doesn't cover a new firing."